# How to turn on customer-managed encryption keys for a Google Cloud project

These steps use Update Google-Managed Project Data Controls, a beta endpoint of the Claude API. It turns a data control on or off for a Google Cloud project used with Claude on Google Cloud's Agent Platform, or changes a region's key or bucket. Controls and regions omitted from a request stay unchanged.

1. **Pick a credential that identifies a user or a service account.** Use an OAuth access token with the `org:admin` scope, or an organization-scoped API key whose user or service account has an organization role that can update these controls. The `admin`, `owner` and `primary_owner` roles qualify. An Admin API key receives a `403` error.
2. **Find the project number.** The `project_number` path parameter is a string such as `123456789012`. The project ID does not belong there.
3. **Set the headers.** `anthropic-beta` takes an array of beta names, and `anthropic-version` is optional.
4. **Send `cmek`, the customer-managed encryption key control, with `type: "enabled"`.** Its optional `external_key_ids` map assigns an External Key ID (`ekey_...`) to each region code.

```bash
curl https://api.anthropic.com/v1/organizations/providers/google/projects/123456789012/data_controls \
    -H 'Content-Type: application/json' \
    -H 'anthropic-version: 2026-10-21' \
    -H 'anthropic-beta: google-managed-data-controls-2026-09-01' \
    -H "Authorization: Bearer $ANTHROPIC_API_KEY" \
    -d '{
      "cmek": {
        "type": "enabled",
        "external_key_ids": {"us": "ekey_01SDCCSbTxrXDpWc1phhtcfK"}
      }
    }'
```

The same `type: "enabled"` shape changes keys later, while the control is on. An External Key ID sets a region's key, `null` removes it, and a region missing from the map keeps the key it has. At least one region must hold a key for as long as the control is on, so in this example `us` cannot be set to `null` unless another region has a key.